**The `showClearContextOnPlanAccept` setting in Claude Code**

`showClearContextOnPlanAccept` is the setting that restored the "clear context" option in Claude Code's plan mode. It mattered from version 2.1.81, released on March 20, 2026, which changed plan mode to hide that option by default. Setting the value to `true` brought the option back:

```json
"showClearContextOnPlanAccept": true
```